**A valid pairing that still returns a 400**

A request to the Claude API can name a permitted executor and advisor in the beta advisor tool and be rejected anyway. Take `claude-sonnet-5` as executor (request `model`) and `claude-opus-5-6` as advisor (tool `model`). Claude Opus 5.6 requires data retention, so the call fails with a 400 where the organization doesn't meet that requirement. The replacement covers the same executors: like `claude-opus-5-6`, `claude-opus-5`, `claude-fable-5` and `claude-mythos-5`, it can advise all supported ones except `claude-fable-5-1`, `claude-mythos-5-1`, `claude-fable-5-2` and `claude-mythos-5-2`. That replacement is `claude-opus-5-5`.

```json
{"type": "advisor_20260301", "name": "advisor", "model": "claude-opus-5-5"}
```